**Three Braintrust features compared**

Anthropic's case study of Braintrust, an AI-powered recruiting platform, lists three features through which the company integrated Claude into the hiring lifecycle. They differ in task, purpose and readiness.

| Feature | What it does | Purpose | Status in the case study |
|---|---|---|---|
| AIR (AI Recruiter) | Conducts initial screening interviews | Save recruiters time and give more candidates a chance | In use, powered by Claude 3.5 Sonnet |
| Job Description Generator | Helps clients quickly create compelling job postings | Increase the number of qualified applicants | In use by 50% of clients |
| Semantic Search | Lets recruiters search for candidates with natural language queries | Offer an alternative to rigid filters | In development |

AIR is the feature that interviews candidates, and the only one for which a specific model is named. Besides the time it saves, it is meant to give talent an experience in which they are understood and listened to.

The Job Description Generator is a Claude-powered assistant for the employer's side. Chief Product Officer Elena Luneva reported its adoption and effect: "50% of clients are already using the job description generator. Those jobs now get 25% more applicants because the descriptions are richer." The explanation that richer descriptions caused the increase is Luneva's.

Semantic Search was still being built at the time of the case study. Its design has a recruiter describe the candidates they want in ordinary language instead of setting rigid filters.